Kwame sells commercial kitchen equipment. An email thread titled "walk-in cooler quote, Harbor St" arrives, and he wonders how an assistant could connect it to the right opportunity when the wording differs from the title he gave it in HubSpot.

The `crm-autopilot` skill in Anthropic's Small Business plugin reads the deal field `dealname` for two purposes, according to its reference file `hubspot-fields.md`. It displays the name to the user, and it uses the name for a fuzzy match against the topic of an email or meeting. A fuzzy match is an approximate one, so the thread's topic doesn't need to repeat the deal's name word for word.

The skill also reads each deal's associated contacts. It uses them to determine whether the participants in recent emails or meetings are on the deal, which would show whether the person writing to Kwame is already attached to it.